Daniel manages a small research team, and earnings season starts next week. He wants each analyst ready in advance so that nobody is installing software at nine at night with a stock moving.

Updating a financial model after earnings with Claude needs three things in place:

1. The portfolio folder containing the model is attached in Claude Cowork, so Claude can read the model.
2. The S&P Global connector is enabled, which is how Cowork pulls the earnings release and call transcript.
3. The Claude for Excel and PowerPoint add-in is installed, because cell edits and slide builds happen there.

The first two cover the cross-referencing that Cowork does. The third covers the rest of the work: an analyst changes cells in Claude for Excel with the workbook open, then opens the deck in Claude for PowerPoint to build the meeting page.